A message such as "You declined the sign-in" can be wrong for an app that uses the beta for signing in with Claude. Some people return from the authorization step without approving because they weren't able to approve, not because they refused. Better wording says only that the sign-in wasn't completed, paired with an alternative login method. Both situations, a decline and an inability to approve, reach the app as the same error on the redirect: `access_denied`.